Every night, a batch job at a SIEM add-on vendor generates Anthropic Verification Portal links for all new accounts and queues them for the weekly digest email. Customers who click them report that nothing works.

These are enrollment links, which let an end customer connect their Claude Platform user profile to their own Anthropic organization, and they are short-lived. A link works until the time in the response's `expires_at` field, about an hour after it was created. A link made ahead of time and sent in an email that someone might read later is likely to be dead on arrival. The vendor removes the nightly job and creates the link at the moment the customer asks for it, such as when they click a button in the product. The digest can point to that button instead.